**If a Claude model is marked deprecated, that means my requests to it will fail, right?**

Not yet. In the Claude Models API, the `lifecycle` field separates three stages, and failure belongs to the last one. A `deprecated` model can still be called by organizations that already have access, although it is heading toward retirement and new adopters cannot start using it. A `retired` model is no longer available, and inference requests that name it fail; its entry stays in the catalogue as the historical record of the retirement. The default stage, `active`, means the model is usable, open to new adopters and not scheduled for retirement.